Krisp is a plugin listed in the Claude Marketplace on claude.com. Its tagline reads "Add your meetings context via transcripts and notes", which sums up its job: it brings what was said and recorded in a user's meetings into Claude. The listing page carries an "Add to Claude" link for adding the plugin.